**Experiment plan: three token tests for a Claude Fable 5.2 migration**

Each test below changes one variable and runs against your own tasks.

**Test 1: hide the prompt-text budget.** Some harnesses (the code that runs the agent loop) print a token budget for the task and the amount remaining. How large that number is affects how much Claude Fable 5.2 spends. Anthropic removed a large budget on coding tasks at `high` and `xhigh` effort and saw lower cost with equivalent performance. Run your tasks with and without it. The result concerns text in the prompt only. The API's task budgets are a beta feature that this testing didn't cover.

**Test 2: replace "think less" wording with lower effort.** A line like "answer directly without deliberating" was usually obeyed by Claude Fable 5.1. Claude Fable 5.2 keeps thinking despite it at `medium` effort and higher. Delete the line, step the effort level down, and compare quality with your evals.

**Test 3: price the dropping of thinking blocks.** This test applies if the harness modifies the system prompt, tools, or a past message between requests. Under preserved thinking on Claude Fable 5.2, such an edit invalidates the thinking blocks that come after it. The default outcome is a rejected request on the Messages API and dropped blocks on the Message Batches API. A beta setting makes the Messages API drop them too:

```text
beta header: thinking-binding-controls-2026-08-01
thinking.block_binding.prefix_mismatch_behavior = "drop_block"
```

Record output tokens before relying on this setting. In Anthropic's worst case, with earlier thinking dropped every turn, Claude Fable 5.2 thought again and used more of them. Your increase depends on how frequently earlier turns get edited.